**We're moving an Agent Skill from claude.ai to the Claude API. What should I check about its dependencies first?**

Check whether every package that the Skill needs is already available, because the two platforms treat dependencies differently. Skills run in a code execution environment, and its limits depend on the platform. On claude.ai, that environment can install packages from npm and PyPI and can pull from GitHub repositories. On the Claude API, it has no network access and no runtime package installation, so an install step or a GitHub download that worked on claude.ai isn't possible there.

Before the move, write the required packages into `SKILL.md`, the Skill's main instruction file. Then look up each one in the code execution tool documentation to confirm that it's available.